**Where Sealed Safety Data goes**

The customer's own storage, not Anthropic's, is the destination for Sealed Safety Data. For that reason, a "not stored" description in the Claude API feature eligibility tables has a narrower sense under the arrangement that uses it: Anthropic is the party that does not store the data. The arrangement is Enterprise Frontier Safeguards zero data retention (EFS ZDR), currently in beta. It begins to apply when the customer's setup takes effect, and the tables describe it for `api.anthropic.com` only.